**Q: When a Managed Agents session goes idle, can my Go code tell that it stopped because of a refusal? And do repository problems get their own errors?**

Version 1.77.0 of the Anthropic Go SDK (anthropic-sdk-go), released 2026-09-30, addressed both. It added a refusal stop reason and a `stop_details` field to Managed Agents session idle events, so code handling an idle event can check whether the stop reason was a refusal. The same release added repository error types to Managed Agents session errors. Both additions require 1.77.0 or later, so upgrade first if your project is on 1.76.0 or an older release.